**Q: Total beginner. Does Anthropic assign me a Claude API key when I sign up, and do I log in with it once per session?**

Neither. On Claude Platform, an API key is a secret that you create yourself, and your code sends it with each request, not once at the start. The kind of key that calls Claude through APIs such as Messages is the Developer API key. Expect a shorter label in the Claude Console (`platform.claude.com`): it calls a Developer API key just an "API key" and lists those keys on its **API keys** page. The other kind, the Admin API key, is for managing and reporting on an organization and can't call Claude.